**Q: I already use Claude in my browser. What would I gain by installing the desktop version?**

The Claude desktop app runs on Mac, Windows, and Linux (beta), and it adds things that depend on Claude being on your computer. You can open Claude from any app with a shortcut. Claude can work in more of your apps and websites, and it can read, edit, or save files directly in your local folders, which lets it carry a task further from start to finish.

You lose nothing by switching between devices. Conversations, projects, memory, skills, uploads, voice, and connectors (links to tools such as email, calendar, Slack, and Drive) work the same on the web, your phone, and the desktop app.